# Case study: a review panel that displays an advisor's advice

A team builds a code-review tool on Claude Managed Agents (beta). Their agent has an advisor, a second model that the agent consults, and a side panel in the tool shows the advice to reviewers. The team plans to move the agent to a new model, and the current advisor doesn't pair with it, so the advisor's model has to change too. This example is invented to show two checks that come before the update.

**Check one: will the panel still have text?** With some advisor models, the agent reads the full advice while the client sees only a placeholder. The new agent model might pair only with an advisor of that kind. The agent would keep benefiting from the advice, but the panel would lose its content. Because their code reads the advice, the team studies how consultations work before changing either model.

**Check two: what type is the `multiagent` block?** They retrieve the agent and read the block's type, since it decides what is safe to send:

| Block type | What to send | What happens to omitted settings |
| --- | --- | --- |
| `multiagent_20261001` | Only `type` and `advisor` | The agent keeps them |
| `coordinator` | The whole block as retrieved, with the advisor's new model | Each one takes its default |

Their block turns out to be `coordinator`. A teammate's first draft sent just the type and the advisor, which would have reset the block's other settings to their defaults. The corrected request copies the retrieved block, changes the advisor's model and nothing else in it, and travels in the same update as the agent's new `model` object.

On Amazon Bedrock, parts of this don't apply as written.